A finance director wants her export as a spreadsheet she can open directly, and asks what settings go into the request. The `tres-report-create` skill in the TRES Finance plugin for Claude Code says to always include four export parameters. `exportFormat` is the UPPER_CASE value from the report catalog. `exportName` is a descriptive, unique name, used later to match the report when polling. `currency` is `"usd"` unless the user says otherwise. `outputFormat` is `"CSV"` for downstream analysis or `"XLSX"` if the user wants a spreadsheet.

```json
{
  "exportFormat": "BASIC_RAW_TRANSACTIONS",
  "exportName": "Transaction Ledger Q1 2025",
  "currency": "usd",
  "outputFormat": "XLSX"
}
```

Her Transaction Ledger is date-ranged, so `timestamp_Gte` and `timestamp_Lte` are added too. Login History is an exception: its `loginHistoryExport` query takes no currency.